A veterinary supply shop's reorder agent bought forty cases of the wrong bandage size. Did the inventory lookup return bad data, or did the agent misread good data? The final message alone cannot settle it.

The agent runs on Claude Managed Agents (beta on the Claude API and Claude Platform on AWS), so a Developer or Admin can open the session in the Claude Console's session viewer and read the transcript. The transcript groups the conversation by model request. It includes thinking, tool calls with both their inputs and their results, and message text as it streams. Comparing the lookup's input and result with the thinking that followed shows where the size went wrong. To share the evidence, filter the events and then copy or download them as JSON.